**For an AWS-hosted key, how does Claude Platform know which KMS key I mean? I'm scripting this in Python.**

You identify it by its key ARN, passed as `kms_arn` inside `provider_config` with `type` set to `"aws"`. This Python SDK call registers the AWS KMS key as a customer-managed encryption key (CMEK) external key through the Admin API:

```python
client = anthropic.Anthropic()

external_key = client.organization.external_keys.create(
    display_name="<friendly-name>",
    geo="us",
    provider_config={"type": "aws", "kms_arn": "<key-arn>"},
)

print(f"id: {external_key.id}")
```

Choose a display name for `<friendly-name>`, and authenticate with an `org:admin` access token. This procedure is for Claude Platform. Claude Platform on AWS is a different case with its own CMEK setup steps.